**I've done SOX testing for years and would rather hand-pick the risky items. Can targeted selection replace the random sample in the sox-testing skill?**

Not as the skill defines it. The sox-testing skill in Anthropic's Finance & Accounting plugin (anthropics/knowledge-work-plugins) describes targeted selection as a "supplement to random, for risk-based testing," so it adds to a random sample instead of standing in for one. Targeted selection picks items that have specific risk characteristics, and the skill names three: high dollar, unusual and period-end. It also comes with a documentation duty, because the rationale for the targeted selections must be recorded.